**Recalling and saving context in Cowork Memory**

Recalling what happened before, and saving important context while work goes on, are both jobs of a single skill in the Cowork Memory plugin. The recall is meant to take place at the start of every Cowork session. The saving is meant to happen throughout a session and covers things like decisions and file changes. Together they give persistent memory across Cowork sessions, and the skill responsible is called `cowork-mem`.